**Q: Chatty question, sorry! We're a Claude Enterprise shop, and I heard that adding our own key enables Access Transparency for the whole org. So staff chats in claude.ai get access records as well?**

Half right. On Claude Enterprise, attaching a customer-managed encryption key (CMEK) turns on Access Transparency, which logs Anthropic personnel's views of covered content, for your whole organization. Content in claude.ai isn't covered, though.

This holds only when no earlier case fits. Offering Enterprise Frontier Safeguards to your customers is checked first, followed by Claude Platform, Claude Platform on AWS, or Claude Models on Google Cloud (Anthropic managed). Whichever case applies, attaching a key never turns on Access Transparency for other organizations under the same parent organization.